**Q: I assumed T. Rowe Price's investment people use Claude Code to pull their research material together. Is that how it works?**

No, the product for that job is Claude Cowork. For research, investment professionals at T. Rowe Price, a global investment management firm, ask Cowork to synthesize complex information, which leaves them more time for analysis and debate. Claude Code is what the firm's developers work with, to build and improve tools for the investment and operating teams. Research is one of three areas of Claude use described when T. Rowe Price and Anthropic announced the expansion of Claude on September 10, 2026. The other two are multi-step processes and tool building.